**Self-test: four questions on Google Cloud identity and the Claude API**

Workload Identity Federation (WIF) gives a workload short-lived Claude API access in exchange for a signed identity token. Each statement below is true or false.

**1. Only Cloud Run can obtain a Google-signed identity token for this purpose.**
False. Any Google Cloud compute environment that can reach the instance metadata server may request one for its attached service account. The list includes Cloud Run, Cloud Functions, App Engine, Compute Engine (GCE), and Google Kubernetes Engine (GKE) with Workload Identity.

**2. An application built on Claude Models on Google Cloud (Anthropic managed) has to set up WIF first.**
False. Users of that offering authenticate with Google Cloud credentials and skip the Google Cloud federation setup.

**3. A GKE pod can federate to the Claude API even when its Kubernetes service account has no Google service account bound to it.**
True. The pod can rely on the cluster's own OpenID Connect (OIDC) issuer together with a projected `serviceAccountToken` volume, following the Kubernetes WIF pattern.

**4. In the case described in question 3, the token's issuer is still `https://accounts.google.com`.**
False. That path uses an issuer that belongs to the individual cluster, with the form `https://container.googleapis.com/v1/projects/PROJECT/locations/REGION/clusters/CLUSTER`. The `https://accounts.google.com` issuer applies when the pod gets a Google-signed token through GKE Workload Identity with a bound Google service account.